**Resolution tier and whether Claude resizes an image**

A Claude model's resolution tier, standard or high-resolution, sets its image limits and so determines whether a given upload to the Claude API gets resized. A 1075×1520 scan costs 2,145 visual tokens. A high-resolution-tier model has a budget of 4,784 tokens, so it leaves the scan at its original size, and the coordinates it returns map directly onto the original image with no rescaling.